To learn what a Teams channel said about a marketing campaign, a user with a work or school account can have Claude read the channel and chat discussions. Having Claude post a message to that channel or to a chat requires the organization to have write actions turned on. Asking it to alter a Teams setting or a permission won't work at all. These are the Teams Chat capabilities of the Microsoft 365 connector for Claude.